**New to this. One plugin in my validation report has `marketplace_validate_source_not_checked`. Is that plugin broken?**

The warning does not say that the plugin is broken. It says that its source was not examined. Marketplace validation in the Claude Enterprise Plugins API (`validate_repository` and `validate_archive`, which preview what a synchronization would do) does not fetch plugin sources on hosts other than GitHub. A plugin whose source is on such a host normally receives the `marketplace_validate_source_not_checked` warning.

That plugin is checked later, when the marketplace actually synchronizes. Because warnings do not make `valid` false, a report can show `valid: true` while this plugin's source remains unchecked.